**714 activity types in the Compliance API**

There are 714 activity types in the response type for `GET /v1/compliance/activities`, the endpoint of Anthropic's Compliance API that lists compliance activities for the authenticated tenant. That total comes from three types named up front plus 711 others:

```
AbuseDecisionReceived or AccountDeleted or AccountMigrationCompleted or 711 more
```

Each of these is one alternative in a single union type, and the name of that union is `ActivityListResponse`.